The Feature Factory's MCP server, which wrapped Twilio APIs as tools for Claude Code, was broken for 35 days without anyone noticing. Twilio's Michael Carpenter, who built the project, said the server had been failing silently since the day it was configured. Claude Code would spawn the process, get EOF (end of file), and quietly move on with no error or warning. The fix that Carpenter finally found was 53 lines of TypeScript.